# Strings to search for before switching a codebase to Claude Haiku 5.5

A text search catches most Messages API code that works on Claude Haiku 4.5 and fails with a 400 error on Claude Haiku 5.5. Four patterns need attention.

**Search for `budget_tokens`.** Hits such as `"thinking": {"type": "enabled", "budget_tokens": 8000}` are rejected. Rewrite the request with adaptive thinking and an effort level:

```json
{
  "model": "claude-haiku-5-5",
  "max_tokens": 16000,
  "thinking": { "type": "adaptive" },
  "output_config": { "effort": "medium" },
  "messages": [{ "role": "user", "content": "..." }]
}
```

**Search for `assistant` where messages are assembled.** What matters is an assistant turn placed last in `messages`, known as a prefill. Retry handlers are worth reading closely. If one appends a partial reply for the model to extend, move that into the user message: "Your previous response was interrupted and ended with `[previous_response]`. Continue from where you left off." Prefilled context reminders relocate to the user turn as well.

**Search for `computer_20250124`.** Declaring this computer use tool fails on Claude Haiku 5.5, which uses the `computer_toolset_20260801` toolset.

**Search for `fine-grained-tool-streaming-2025-05-14`.** This beta header triggers the error when a toolset entry is in the same request. The previous fix can therefore expose it: once `computer_toolset_20260801` is declared, the header and the toolset meet. Remove the header and put `eager_input_streaming: true` on every user-defined tool that needs fine-grained streaming, leaving the other tools alone.